**I'm new to Claude Enterprise administration. How can I see what a custom role actually lets people do?**

Use the Admin API's `GET /v1/organizations/rbac_roles/{rbac_role_id}/permissions`, with a key that has `read:members`. In the Python SDK:

```python
client = anthropic.Anthropic()

permissions = client.beta.organization.rbac_roles.permissions.list(
    "rbac_role_01CdEfGhIjKlMnOpQrStUv", limit=20
)

for permission in permissions:
    print(permission.action)
```

You get `rbac_role_permission` rows with two parts. The `resource` is the thing the permission applies to: your organization's product features, a connector tool, a connector OAuth scope, a single connector, or all connectors. The `action` is what the role may do with it. This row grants `use` of one connector tool:

```json
{
  "type": "rbac_role_permission",
  "resource": {
    "type": "connector_tool",
    "connector_id": "mcpsrv_01WxYzAbCdEfGhIjKlMnOp",
    "tool_name": "search_tickets"
  },
  "action": "use"
}
```